# How to Retry After an `InputRequiredResult` in an MCP Client

Under the ephemeral workflow of Model Context Protocol proposal SEP-2322 (created 2026-02-03), an `InputRequiredResult` is an incomplete response telling the client to retry its original request. SEP-2322 is Final and preserved as a historical record, so check the current MCP specification for authoritative requirements. Two optional fields decide what the client does next.

1. **Look for `inputRequests`.** When the field is present, the client MUST construct the requested input before it retries. When it is absent, there is nothing to gather, and the client MAY retry immediately.
2. **Look for `requestState`.** When the field is present, copy the exact value into the retry, which the client MUST do. Clients MUST NOT inspect, parse or modify the string, or make assumptions about what it holds.
3. **Add no state of your own.** If the result had no `requestState`, the retry MUST NOT include one.

Load shedding shows the case with state and no input. Server instance A has done substantial computation on a tool call, finds itself overloaded, and returns what it has accumulated (the value is illustrative):

```json
{
  "jsonrpc": "2.0",
  "id": 1,
  "result": {
    "resultType": "input_required",
    "requestState": "foo"
  }
}
```

No input was requested, so the client may send the call again at once:

```json
{
  "jsonrpc": "2.0",
  "id": 2,
  "method": "tools/call",
  "params": {
    "name": "get_weather",
    "arguments": { "location": "New York" },
    "requestState": "foo"
  }
}
```

The load balancer routes the retry to instance B. That instance starts from the state it finds in the field, picks up where instance A stopped, and eventually returns a complete response.